Sometimes an application wants Claude to take in a prompt, cache it and say nothing back. The Messages API supports this: the prompt passes into the model, each `cache_control` breakpoint gets its cache write, and the call comes back at once without output. The request carries a stand-in user turn that receives no answer, and its text can be `"warmup"` or anything else containing a non-whitespace character. The setting that triggers this pre-warm behavior is `max_tokens: 0`.